Kofi is writing unit tests for a model picker and needs a realistic fixture. He isn't sure which field holds the machine identifier and which holds the label that people read.

The reference example for the Claude API's List Models endpoint (`GET /v1/models`) shows Claude Opus 5.5. Trimmed to five of its fields, the entry is:

```json
{
  "id": "claude-opus-5-5",
  "display_name": "Claude Opus 5.5",
  "lifecycle": "active",
  "line": "opus",
  "type": "model"
}
```

`id` is the unique model identifier, and `display_name` is the human-readable name suited to his dropdown. `line` names the model line, here `opus`; it can be `null` and should not be inferred from the `id`. In the example, `lifecycle` is `active`, which means available for use, open to new adopters and not scheduled for retirement. `type` is always `model`.